**My uploads never have a path. Is that a problem?**

*So here's my setup: some documents sit behind URLs, and others are strings my app builds on the fly. I believed the Anthropic Java SDK only uploaded from the filesystem.*

It takes an `InputStream`, so both of your cases work. Pass the stream to `value(...)` on a `MultipartField` builder, along with a filename and a content type. For a URL:

```java
MultipartField.<InputStream>builder()
    .value(URI.create("https://example.com/path/to/file").toURL().openStream())
    .filename("document.pdf")
    .contentType("application/pdf")
    .build()
```

For bytes held in memory, wrap them in a `ByteArrayInputStream`:

```java
MultipartField.<InputStream>builder()
    .value(new ByteArrayInputStream("content".getBytes()))
    .filename("document.txt")
    .contentType("text/plain")
    .build()
```

Put either expression inside `FileUploadParams.builder().file(...).build()`, then call `client.files().upload(params)` to get back a `FileMetadata`. `MultipartField` is in `com.anthropic.core`.